**Domain claiming in Claude Enterprise**

Domain claiming is a process that an admin of a Claude Enterprise organization initiates for the company's email domain, such as @yourcompany.com. Once it starts, every personal Claude account tied to that domain is set to close, whether the plan is Free, Pro, Max, or Ultra. The claim reaches only accounts on the organization's verified domain, meaning the work email. A separate Claude account registered with a personal address, like Gmail or Yahoo, is not affected.